After porting a podcast show-notes generator from Python to TypeScript, a developer notices that its Claude requests now go to `us-east-1`. Her AWS config file names `us-west-2`, and the Python version had respected it.

The two Amazon Bedrock clients look in different places. When `awsRegion` is omitted, the TypeScript `AnthropicBedrock` client reads the `AWS_REGION` environment variable, and if that is absent it defaults to `us-east-1`. It never consults `~/.aws/config` for the region. The Python client does use that file, which explains the change in behavior.

She can export `AWS_REGION` or state the region in code:

```typescript
import AnthropicBedrock from "@anthropic-ai/bedrock-sdk";

const client = new AnthropicBedrock({ awsRegion: "us-west-2" });
```

With `awsRegion` set, requests go to that region and the `us-east-1` fallback doesn't apply.